A language-learning app grades student essays with Claude. Caching and batching are already in place, an eval exists, and the developer wants an orderly way to learn how cheap the setup can get.

The stepping-down method for the Claude API works one notch at a time against the eval:

1. Sweep effort on the current model, testing progressively lower levels.
2. If `low` passes, drop one model tier, after confirming which parameters and effort levels that tier supports.
3. Reset effort to the new tier's default.
4. Sweep down again from there.

Each notch is measured on pass rate and cost per task together, and a change that gives back accuracy is reverted. If the grader already runs on the cheapest tier, no further step exists: the model lever is exhausted, and the developer should report it that way.